**commerce-prompt-caching: the three-turn deployment check**

The commerce-prompt-caching skill, from Anthropic's commerce-builder plugin, recommends a short check for prompt caching in a deployed commerce agent: run one conversation of three turns, then read the usage reported for the second and third turns. The skill says that a proxy or retry layer that rewrites requests shows up in this check and nowhere else.